**I run our company's Claude Enterprise org and want to decide whether one of our plugins is required for everyone or just for one team. Is there an API call for that?**

Yes. The Claude Plugins API has an endpoint called Set Plugin Installation Setting:

```
POST /v1/organizations/plugins/{plugin_id}/installation_settings/{target}
```

It sets a new installation setting, or changes an existing one, for a Plugin that your organization owns. The scope depends on the `target` in the path: you can write the setting for the whole organization or for a single RBAC Group. It works only on organization-owned Plugins, since member-owned Plugins use shares instead, and the Plugins API is limited to Claude Enterprise organizations.